**Reviewer's checklist for an earnings-preview-beta report**

A finished single-company earnings preview from the earnings-preview-beta skill, part of S&P Global's partner-built plugin in anthropics/financial-services, can be checked against its HTML template with this list.

**Length and style**
- The report runs 4-5 printed pages before the appendix, which is additional.
- Body text, headings, tables and charts are all set in Arial Narrow.
- No emoji appears in any heading, table, chart label or paragraph, since this is a professional research document.

**Chart setup**
- The Chart.js annotation plugin is registered ahead of all chart creation. The template's script block includes the call, `Chart.register(window['chartjs-plugin-annotation'])`.

**Numbers**
- Revenue and market cap in $B show 1 decimal, and revenue in $M shows none.
- EPS and stock prices show 2 decimals.
- Margins show 1 decimal followed by %.
- Growth rates show 1 decimal and a + or - sign.
- P/E ratios show 1 decimal followed by 'x', as in "25.3x".

**Links**
- Each fact in narrative text, bullets, table cells and blockquotes is wrapped as `<a href="#ref-N" class="data-ref">CLAIM TEXT</a>`, whether it is numeric or qualitative.
- Every `ref-N` matches an Appendix row, IDs run sequentially from `ref-1`, and a claim cited more than once keeps a single ID.
- Axis labels and tooltips on charts are exempt.

**Appendix**
- It comes last, after all figures, and starts with "Analysis is AI-generated — please confirm all outputs".
- The columns are Ref # | Fact | Value | Source & Derivation, and each unique claim has one row.
- Subheading rows divide it into Quarterly Financials, Valuation, Transcript Claims, Estimates & Consensus, News & Analyst Commentary, and Stock Performance.